**Q: Does the assistant-ui Managed Agents quickstart have known rough edges that were left in on purpose?**

It has two, both kept after review because fixing them costs more complexity than they're worth.

First, if a chat's very first history fetch fails while the live event tail stays healthy, the transcript can sit empty behind an error banner. The next send or a tail hiccup retries the load, and sending always re-awaits the load first, so it self-heals.

Second, two custom-tool calls parked at once whose result POSTs both fail can retry out of step, because they share one backoff timer. Every success or failure re-sweeps the pending set, so they converge. A hard stall requires one call to silently exhaust all its attempts first.